A window installer prices a job correctly and still worries that the customer will balk, because on the phone she mentioned a far smaller bill from last time.

The output template of the proposal-builder skill, in Anthropic's Small Business plugin, shows this kind of risk in its made-up example. On a call, the customer Dana said "we paid around 8 last time." That price covered two units, so USD 18,650 for five is consistent. The owner's review still suggests saying so in the cover note, because the headline number is more than double what she remembers.

The template calls this note "the kind of thing that wins jobs." It came from the call transcript rather than from the pricing, and the template says no template would have surfaced it. The note appears under "Worth knowing before you send," which only the owner sees.